A field technician at an equipment rental firm has a fuel receipt to explain and isn't sure what to write in the expense memo or whether the purchase fits company rules. Meanwhile, the accountant down the hall wants to monitor whether spending follows those rules. Both needs are covered by the Brex listing in the Claude marketplace, which describes what each group gains when Brex is connected to Claude. According to the listing, finance teams monitor compliance and run powerful queries. Employees, for their part, get personalized memo guidance, answers about policy and status updates. So the technician falls on the employee side, asking for help with the memo and the policy question, while the accountant uses the finance side to check compliance and query the company's data.